A C# developer at a payroll bureau copies field names from a colleague's Java cost tool, and the compiler rejects them. Both tools read Claude's Usage and Cost Analytics API reports by claude.ai project and look up names in the Claude Enterprise Analytics API.

The SDKs spell these fields in their own styles:

| API field | Java | PHP | C# and Go |
| --- | --- | --- | --- |
| `claude_project_id` | `claudeProjectId` | `claudeProjectID` | `ClaudeProjectID` |
| `project_id` | `projectId` | `projectID` | `ProjectID` |
| `project_name` | `projectName` | `projectName` | `ProjectName` |
| `time_bucket_width` | `timeBucketWidth` | `timeBucketWidth` | `TimeBucketWidth` |

C# and Go also capitalize `amount`, `usage` and `cost` as `Amount`, `Usage` and `Cost`. Java and PHP differ only in the ID ending: `Id` in Java, `ID` in PHP. The developer should use the last column with the latest SDK. Reports by project and project tag are in beta and available only to Claude Enterprise organizations with access to project tags.